**Q: I've got a GitHub token ready. Do I add it to Claude Tag as a custom connector with the Bearer type so Claude can work in our repos?**

No. For GitHub repositories, Claude Tag uses the Claude GitHub App rather than any of the custom connector credential types, **Bearer** included. Configure GitHub access through the app.

Through the Claude GitHub App, Claude can work with branches, pull requests, review, and CI follow-up. In an Anthropic-hosted environment, GitHub API requests and git operations go through a separate GitHub proxy that limits them to the repositories you granted to the channel, although git may still be able to clone public repositories you didn't grant.